**Test plan for a Java tool runner that retries on the token limit**

*Component under test.* The code uses the beta tool runner from the Claude Java SDK, which loops over Messages API requests, runs tools, and appends each tool-call turn to its history unless the loop body takes over.

```java
BetaToolRunner runner = client.beta().messages()
    .toolRunner(ToolRunnerCreateParams.builder()
        .initialMessageParams(MessageCreateParams.builder()
            .model(Model.CLAUDE_OPUS_5_6)
            .maxTokens(1024)
            .addUserMessage("Compare this week's weather across ten ports.")
            .addTool(getWeather)
            .build())
        .maxIterations(10L)
        .build());

long ceiling = 8192;

for (BetaMessage message : runner) {
    if (BetaStopReason.MAX_TOKENS.equals(message.stopReason().orElse(null))) {
        long current = runner.params().maxTokens();
        if (current >= ceiling) {
            break;
        }
        long doubled = Math.min(current * 2, ceiling);
        runner.setNextParams(runner.params().toBuilder().maxTokens(doubled).build());
    }
}
```

*Case 1: construction.* Confirm that the tool is registered on the inner `MessageCreateParams` builder beside the model, limit, and user message, and that the cap of `10L` sits on the outer `ToolRunnerCreateParams` builder.

*Case 2: truncation below the ceiling.* A response stops at 1024 tokens. Expect the next request to carry 2048 and to omit the truncated message. `setNextParams()` flags the turn as user-managed, so the yielded message is discarded and the supplied parameters are sent unchanged.

*Case 3: truncation at the ceiling.* `runner.params().maxTokens()` returns 8192. Expect a `break`, with the truncated response accepted.

*Case 4: clamping.* Start from 5000 tokens. Expect 8192, since `Math.min` caps the doubled value of 10000.

*Case 5: ordinary tool call.* The branch is skipped. Expect the runner to append the assistant message and tool results and continue.

*Case 6: no tool calls left.* Expect the loop to exit. Cases 5 and 6 pass because parameters change only on the `MAX_TOKENS` branch.